**First-cut draft or update: two modes of the policy-starter skill**

The policy-starter skill in Anthropic's claude-for-legal repository (ai-governance-legal plugin) names two kinds of team as its reason for existing. One has no written AI usage policy at all. The other relies on a 2024-vintage policy that is silent on the state AI laws, the EU AI Act implementing acts, the 2025 COPPA amendments, or the team's actual use of Copilot and Claude for Work.

Which job the skill performs depends on one heading in the practice profile, the file that records the team's positions.

| | First-cut draft | Update |
|---|---|---|
| `## AI policy commitments` | Empty | Populated |
| Starting point | A new draft | The existing policy as the base |
| Result | A first draft for review | Proposed changes for review |

The command is `/ai-governance-legal:policy-starter` in both modes, and it accepts an optional scope hint such as 'firm-wide', 'legal team only' or 'update existing'. An update request can look like this:

```
/ai-governance-legal:policy-starter "update our existing policy for the 2026 state AI laws"
```

Six parts of the profile drive the draft, and AI policy commitments is only one of them. Company profile supplies the AI role (Builder, Deployer or Both), regulatory footprint, external commitments and practice setting. Use case registry lists what is approved, conditional or a red line. Vendor AI governance records what the team already requires from vendors, while Governance team and escalation says who approves and who escalates. Who's using this gives the role, lawyer or non-lawyer, which governs the header and the "adopt this" framing.